**Q: I'm new to MCP. Could someone walk me through what happens, step by step, when a server can't finish a request without more information?**

In the 2026-07-28 Model Context Protocol (MCP) specification, this is the Multi Round-Trip Requests (MRTR) flow, and it has four steps:

1. The client sends its initial request with the parameters the operation needs.
2. The server determines that those aren't enough and responds by asking for more information.
3. The client gathers that information, from the user or from other sources, and retries the original request with the information included.
4. The server now has enough to complete the operation and responds with the final result.

Both requests come from the client. The server's question travels in its response to the first one.